An internal staff directory at a school district pulls its list of people from Zoom, and Marco, who maintains it, doesn't want every page load to fetch fresh credentials first. The Server-to-Server OAuth with Redis example in the partner-built Zoom plugin (anthropics/knowledge-work-plugins) handles this with a middleware called `tokenCheck`, a function that runs before the route handler.

When a request reaches a protected route such as `GET /api/users`, `tokenCheck` first looks in Redis for a cached token. Only when Redis has none does it ask Zoom for a new one. It then stores that token with a TTL (time to live, after which Redis drops the key) of `expires_in` minus 10 seconds:

```javascript
let token = await redis.get('access_token');
```

```javascript
await redis.setex('access_token', expires_in - 10, access_token);
```

Marco's later requests reuse the cached token until that TTL runs out.